To measure how a skill was used while members had Cowork's features active inside claude.ai chat (Chat and Cowork unified), a Claude Enterprise organization reads two counts. Chat conversations are counted in `chat.distinct_conversation_skill_used_count`, and Cowork sessions in `sessions.distinct_session_skill_used_count`. Both sit under `chat_cowork_unified_metrics` in each row of the beta Get Skill Usage response at `/v1/organizations/analytics/skills`. Parsing code should expect two gaps: the whole field is absent where the unified experience is unavailable, and a date-range request can return null for a count that cannot be computed.